**Annotated log: a membership sync against the Claude Enterprise Admin API**

These lines come from a Python job that edits group membership in a Claude Enterprise (claude.ai) organization. Paths are shortened: `G1` and `G2` stand for `/v1/organizations/rbac_groups/{rbac_group_id}` of two groups, and `U1` to `U4` stand for user IDs.

```
1  GET    G1/members     87 entries, limit 100, has_more true
2  POST   G1/members     U1 -> rbac_group_member
3  POST   G1/members     U2 -> 404
4  DELETE G1/members/U3  -> rbac_group_member_deleted
5  DELETE G1/members/U4  -> 404
6  POST   G2/members     U1 -> 400
```

**Line 1.** The page is short, yet more results remain. The listing skips anyone who is not a current member of the enterprise's organizations, so `has_more` is the signal to follow. Entries arrive oldest first.

**Line 2.** The add returns one membership object, with the same fields as a listed entry: `type: "rbac_group_member"`, `rbac_group_id`, `user_id`, `email` and `created_at`.

**Line 3.** U2 is in none of the enterprise's organizations, which is what a 404 means on an add.

**Line 4.** U3 left the group and is still in the organization. The response carries `rbac_group_id`, `user_id` and the type shown. The Python SDK call behind it puts the user first, whereas `members.add` and `members.list` put the group first:

```python
client.beta.organization.rbac_groups.members.remove(
    "user_01AbCdEfGhIjKlMnOpQrSt", rbac_group_id="rbac_group_01UvWxYzAbCdEfGhIjKlMn"
)
```

**Line 5.** On a removal, 404 means that U4 is not in this group.

**Line 6.** U1 was not in G2, and G2 has `source_type: "scim"`. Its identity provider manages membership, so both adds and removals return 400.